**I'm new to contact center software. In Humach's mAI Pilot, what's the difference between the Digital Voice Agent and Live Agent Assistance?**

They serve different people. The Digital Voice Agent faces the customer: it enables natural language interactions through voice channels, and the Claude customer case study on Humach credits it with quick and accurate responses. Live Agent Assistance supports Humach's human agents instead, summarizing information and providing relevant knowledge while they are interacting with a customer. Both belong to mAI Pilot, Humach's customer experience platform, where the AI functions are powered by Claude in Amazon Bedrock.